Setup code for a solar-installer quoting app builds two Claude Managed Agents (beta) objects in Java: a piece of text and an always-allow policy. Both lines used to pass a fixed label, and both fail to compile on Java SDK v3 (API version `2026-10-21`). The fixes differ.

Java SDK v3 removed the enum of each required `type` field that had only one value, and the builder now fills it in. What remains depends on how many required fields the class has left.

With one left, delete the `.type(...)` call, or use the new `of` factory method that takes that field:

```java
BetaManagedAgentsTextBlock.builder().text("Hello Claude!").build();
BetaManagedAgentsTextBlock.of("Hello Claude!");
```

With none left, `of(type)` no longer exists, and an empty builder does the job:

```java
BetaManagedAgentsAlwaysAllowPolicy.builder().build();
```

Unions containing such a class also lose the overload that took the enum, such as `ofAlwaysAllow(type)`.